Leading spaces, mixed-case hostnames and missing schemes all survive into the address check when a model calls `navigate` in the browser toolset (`browser_toolset_20260801`) of the Anthropic Python SDK. The check sees raw model output, with no trimming, no normalization and no scheme filled in. This raw string is the second parameter, `url`, of the `url_policy` function that you pass to your browser driver. Code that assumes every value begins with `http://` or `https://` will therefore misjudge some of the addresses it is given.